A token is the unit that models use to measure text, and one token is roughly ¾ of a word. Usage limits and API billing are both counted in tokens. Claude Code users mostly meet tokens through the context indicator or the `/cost` command, which shows token usage and spend for the current session. A separate command, `/usage`, shows your plan's usage limits and your current rate-limit status.